**Questions and answers on the Default Attack Surface Reduction report**

These answers concern stage 1 of the attack-surface-analysis skill in Anthropic's Claude Security plugin for Claude Code. The stage finds candidates, which are pieces of code reachable by default but unused by default functionality, and proposes gates to close them off.

*What should the report contain?*
It should contain the pin that reachability claims are relative to, the stage's scope, measurements in numbers, confirmed candidates with their axis movement, and the gates. Each gate is reported as unverified.

*What is axis movement?*
It is the shift a gate produces along a reachability axis, for example from default-reachable to explicit opt-in. The axes are authentication, interaction, configuration gating and protocol session state depth, and the completion checklist wants every proven candidate classified on all four.

*Who confirms a candidate or a gate claim?*
A clean agent does, meaning one that never sees the auditor's trace or notes. The checklist requires this for every reported candidate and every gate claim.

*Where do the items that fell short go?*
The report lists unproven, unresolved and refuted items separately, and none of them enters any count.

*Do the gates protect an insecure custom setup?*
No. The method covers the default configuration's attack surface only. The skill notes that non-default but insecure configurations are routinely exploited too, and that gating the default surface does not address them.

*What happens if a gate must change behavior for a non-default configuration?*
Claude is told to pause and ask whether the user is aware of the tradeoff. A pause is also called for when a reachability trace cannot be completed but the candidate ranks high on complexity times exposure.